Effort is the first control to reach for when reducing thinking on both Claude Fable 5.2 and Claude Sonnet 5.6, but the role of prompting differs between them. On Claude Fable 5.2, lower the effort level instead of adding a prompt: in Anthropic's testing, an instruction to answer directly without deliberating did not stop that model from thinking at `medium` effort and above. On Claude Sonnet 5.6, try `low` effort first, and add the prompt tested on that model to reduce thinking further.